**My Go program misses the first events of a Managed Agents turn**

*I send my message to a Claude Managed Agents session, then start streaming. It seemed like the obvious order, and I assumed the stream would replay whatever I missed. Some early output never shows up, though. Why?*

That assumption is the problem. The stream delivers only events that happen after it has been opened, so anything the session emits between your send and your `StreamEvents` call never reaches it. Reverse the order in the Go SDK's beta sessions API: open the stream, then send the user message.

```go
stream := client.Beta.Sessions.Events.StreamEvents(ctx, session.ID, anthropic.BetaSessionEventStreamParams{})
defer stream.Close()

if _, err := client.Beta.Sessions.Events.Send(ctx, session.ID, anthropic.BetaSessionEventSendParams{
    Events: []anthropic.BetaManagedAgentsEventParamsUnion{{
        OfUserMessage: &anthropic.BetaManagedAgentsUserMessageEventParams{
            Content: []anthropic.BetaManagedAgentsUserMessageEventParamsContentUnion{{
                OfText: &anthropic.BetaManagedAgentsTextBlockParam{
                    Text: "Summarize the repo README",
                },
            }},
        },
    }},
}); err != nil {
    panic(err)
}
```

Your `for stream.Next()` loop comes after the send.